**Too many levers to test one by one**

Testing each idea separately and then combining the winners suits several Claude API latency changes. With a long list of competing options, or with the choice of model and the effort setting open, a search over configurations is worth considering. That choice alters how credit is assigned afterward. To show what, for instance, prompt caching gave the configuration that a search arrived at, the report states how the result shifts with caching alone removed.